Writing a runbook for new hires, an engineer on a SQL-query helper gets to the step after "upload your findings to the bucket" and realizes nobody has defined what done looks like.

For a file-based response to a Safety Case, which is Anthropic's request to investigate messages under Enterprise Frontier Safeguards (beta) on Claude Platform, the check has three steps:

1. Write the response file to `review-responses/<case_id>.json`. In Google Cloud Storage, put `<organization ID>/` before the path.
2. Allow a day, since Anthropic checks that prefix on a schedule.
3. Read the Safety Case file under `review-cases/` and confirm that `status.type` is `closed` and `status.reason.type` is `responded`.

The runbook needs two branches. If `status.type` is still `open`, validate the file and replace it. If `status.reason` is `null`, Anthropic may still have the response, and the Safety Cases API on Claude Platform always gives the reason.